`Icon` is the Model Context Protocol (MCP) 2026-07-28 type for an optionally-sized icon that can be displayed in a user interface. Only `src`, a string, is required. The optional fields are `mimeType` (a string), `sizes` (an array of strings), and `theme` (either `"light"` or `"dark"`).

```typescript
interface Icon {
  src: string;
  mimeType?: string;
  sizes?: string[];
  theme?: "light" | "dark";
}
```